**Q: Where's the "start trial" button in the Claude Console? Procurement wants a proof of concept before we commit to the Claude API company-wide.**

You can't switch on a trial yourself, because the Claude API has no self-serve trial. An organization that is evaluating the API for enterprise use should reach Anthropic's sales team at claude.com/contact-sales and ask about a trial there. Opening a new account won't serve as a substitute, since new accounts carry no free credits and there is no free tier. If your engineers want to experiment in the meantime, they can purchase credits on the Console's Billing page, `platform.claude.com/spending/billing`, with a $5 USD minimum.